Bringing a curl-installed copy of the Claude API command-line tool up to date takes the same line that installed it in the first place, run a second time:

```bash
curl -fsSL https://platform.claude.com/install/ant.sh | sh
```

A separate, shorter command answers the question of whether the tool is installed at all. It is the `--version` flag of the `ant` CLI:

```bash
ant --version
```